**Q: I'm setting up openshell-policy from claude-quickstarts on OpenShell 0.1.2's docker driver. Any gotchas with the image name or TLS?**

Its end-to-end run found one of each. First, bare image names are pulled: `--from shs-openshell-policy` resolves against OpenShell's community registry and fails. Use the full local name instead:

```
localhost/shs-openshell-policy:latest
```

Second, with gateway TLS turned on, the docker driver needs three settings: `guest_tls_ca`, `guest_tls_cert` and `guest_tls_key`. They supply the client certificate that each sandbox's supervisor presents. Both findings come from running the reference on OpenShell 0.1.2 with Docker Desktop on Apple silicon.